**Q: I've been keeping individual engineering tasks off our roadmap and listing only themes and outcomes. Is that in line with how Anthropic's product-management plugin sees roadmaps?**

Yes, that matches its roadmap-update skill. One of the skill's tips reads: "A roadmap is a communication tool, not a project plan." It goes on to say that the roadmap should be kept at the right altitude, which it defines as themes and outcomes rather than tasks. "Altitude" here refers to the level of detail. By leaving task-level work off and showing the broader themes and the results you are aiming for, you are keeping the roadmap at the level that the skill recommends.